Seeing "*.example.com" or "credential-redacted.invalid" as a host in a Compliance API export record means the real host could have held a key or token. The first form is the connector's listed upload host that matched; the second appears when even that listed host might contain a secret. Either way the original scheme and port survive, while path and query are always dropped. This value is `destination_origin` on `claude_file_exported`, filled in for exports to a connector (MCP server) except in organizations with a customer-managed key.